**`renderVideo()` is the call for showing video in Zoom's web Video SDK, right?**

No. For the Zoom Video SDK for Web, Zoom's JavaScript library for custom video sessions in the browser, the video-sdk/web skill of the partner-built Zoom plugin (anthropics/knowledge-work-plugins) is explicit: "Use attachVideo(), NOT renderVideo()". The skill gives the same advice in its troubleshooting shortcuts, where the entry for video not showing points to `attachVideo` in place of `renderVideo`. Its Video Rendering example, `examples/video-rendering.md`, holds the `attachVideo()` patterns. In the skill's quick start path, displaying video is step four, after implementing session join and listening to events.